**Migration note: stream recovery when moving from Claude Opus 4.5 to Claude Sonnet 4.6**

Teams that switch a streaming Messages API integration from `claude-opus-4-5-20251101` to `claude-sonnet-4-6` need to revisit the code that runs after a dropped connection or timeout. The overall plan survives the move, but the continuation request, meaning the new call that picks up an interrupted response, changes shape.

| | Claude 4.5 and earlier | Claude 4.6 and later |
| --- | --- | --- |
| Where the partial response goes | At the start of a new assistant message | Inside a user message |
| What accompanies it | The partial text itself | An instruction to continue from where the model stopped |

For the newer models, this wording can serve as the user message, with the saved output substituted for the placeholder:

```text
Your previous response was interrupted and ended with [previous_response]. Continue from where you left off.
```

Check these items during the migration:

1. **Remove the assistant-message path for the new model.** Any branch that seeds an assistant turn with partial output applies to Claude 4.5 and earlier. Requests to Claude Sonnet 4.6 should use the user-message form.
2. **Lean on the SDK.** Anthropic's SDKs already accumulate streamed messages and handle errors, and relying on those built-in capabilities is the recommended practice for recovery.
3. **Keep constrained requests out of the continuation path.** When a stream that uses structured outputs or strict tools breaks, the partial output should not be continued. Drop it and submit the request again.